`screenshot-audit` is the review skill in the AppScreens plugin, which is listed in the Claude marketplace. It looks at an app's App Store or Google Play screenshots and reports three things: which screenshot to fix first, why that one, and how to fix it. The skill is meant for times when a user wants feedback on their own store screenshots, on a single screenshot or on a caption.